**The `orderBy` parameter in Google Drive API v3**

`orderBy` sorts the results of a file listing. It accepts `createdTime`, `folder`, `modifiedByMeTime`, `modifiedTime`, `name`, `name_natural`, `quotaBytesUsed`, `recency`, `sharedWithMeTime`, `starred` and `viewedByMeTime`. Appending ` desc` to a key sorts it in descending order, and commas separate multiple keys. The google-drive-api skill's reference in anthropics/claude-tag-plugins gives this example:

```
folder,modifiedTime desc,name
```